**The `kvm` group for tasks in Claude Desktop on 3P**

The `kvm` group gives users the access to the device's virtualization that tasks need in Claude Desktop on third-party (3P) on Linux. After installing the offline package, add each person who uses the device:

```bash
sudo usermod -aG kvm <username>
```

Then restart the device. Logging out and back in isn't always enough.